**`Cache-Control: no-store` on a Claude for Microsoft 365 bootstrap endpoint**

`Cache-Control: no-store` is the header to serve with the response of a bootstrap endpoint, the endpoint that can return admin-provisioned skills to the Claude for Microsoft 365 add-in.

```http
Cache-Control: no-store
```

It ensures that no cache between the add-in and the endpoint answers with an older copy. Omitting `Cache-Control` is not a safe substitute, because a response that has `Last-Modified` and no `Cache-Control` can be stored too.